Which details belong in the system prompt of a deployment bot that hops between staging and production? Its developer had put the environment name, feature flags and client version there, and thinking blocks from Claude Fable 5.2 stopped validating after each hop.

Under preserved thinking, the Claude API checks every replayed `thinking` block against the `system` prompt, tools and earlier messages that produced it. Facts that vary by session or request therefore stay out of both `system` and the opening message: date and time, the user or account line, working directory, environment, instruction files only the developer controls, feature flags, and model and client version.

Announce them once in the first user turn, or in a `role: "system"` message appended after it. Afterward, append only what changed:

```json
{"role": "system", "content": "Primary working directory: /repo/worktrees/x (was /repo)"}
```